**`configs`, `confirm`, `tool_configs`: the common ground of both toolset classes**

`configs` determines which members (the individual tools of a toolset) are enabled. `confirm` is the callable that approves or refuses each call. `tool_configs`, written `toolConfigs` in TypeScript, holds fields for the toolset's `tools` entry. All three are constructor options on Claude's browser toolset class and on its computer toolset class, both in beta in the Python and TypeScript SDKs. For the computer class, the option list ends with these three.